**Where to continue when a cross-organization channel blocks Claude**

A DM, or a Slack channel that belongs to just one workspace, is where a conversation with Claude Tag should go when the original channel is shared across Enterprise Grid workspaces paired to different Claude organizations. No one organization's settings cover such a channel, so no admin setting restores replies in it. Moving the conversation is the remedy for the refusal that calls the channel "shared among several Claude workspaces".